Who is speaking matters when a harness adds a rule to a running Claude API agent. A rule such as "stop proposing schema changes" may need to count as the operator's instruction and not as user text. On Claude models that support it, that standing comes from a mid-conversation system message: an entry with `role: "system"` added to `messages[]`. No beta header is involved. Models lacking this support get a `<system-reminder>` text block in the user turn as the fallback.